Lena, who maintains a release, has been handed a newer HTML build of a browser page and must put it into the repository so that compressing the same input again gives the same result.

The repository is anthropics/anthropic-cli, which holds `ant`, the official CLI for the Claude Platform. Its `internal/sessions/web/viewer/viewer.html.gz` is a prebuilt Console session viewer, served by `ant beta:sessions connect --web`, stored gzipped and embedded into the binary as-is. Updating it means gzipping the newer build over the existing file, from that directory:

```sh
gzip -9 -n -c path/to/viewer.html > viewer.html.gz
```

Here `path/to/viewer.html` stands for the location of the newer build. The `gzip -9 -n` options are the ones that keep the output reproducible. Afterwards Lena can confirm which build is vendored by reading the file's `session-viewer-build` meta tag.